Three components divide the work of managing a WordPress site in one Claude marketplace plugin. One handles administration of the site, a second handles its content, and a third handles a WooCommerce store. In that order they are called `wp-admin`, `wp-content` and `wp-woocommerce`. They appear together under the heading "What’s included" on the marketplace page for the plugin Wordpress MCP.